**`traceparent` support in Claude Platform's OpenTelemetry API tracing**

*My understanding was that only SDK-based tracing can carry trace context, so API tracing on Claude Platform would ignore `traceparent`. Is that right?*

That is mistaken. OpenTelemetry API tracing on Claude Platform, the form that is set up by adding a telemetry destination through the Admin API or the Console, supports `traceparent` propagation. `traceparent` is the value that carries trace context from one service to the next.

API tracing also comes with its own delivery rules, its own limits and its own delivery errors, so check those before you depend on it. All four topics (propagation, delivery rules, limits and delivery errors) are covered at `https://platform.claude.com/docs/en/manage-claude/opentelemetry/api.md`.